Last week Ren gave Claude a Linear API key through the main connector list. Today he is assembling a reusable access package for the design team's Slack channels, and when he adds Linear to it, the form asks for a secret again. The key he saved earlier isn't offered.

Claude Tag works this way by design. The package is a bundle, and a connector added under a bundle's **What's in it** gets a new credential that belongs to that bundle. A credential already added on the **Claude's connectors** tab can't be picked there, and neither can one that lives in another bundle. Ren can enter a credential for this bundle. Alternatively, he can leave Linear out of it and choose where the existing credential applies under **Assign access** on the connector's page.